**Getting a plugin listed publicly**

To give a plugin a public listing in the directory, submit it through the developer portal. This differs from publishing to your own Claude Team or Enterprise organization, which makes a plugin available to fellow members. A member who has permission to submit reaches the portal from organization settings by selecting the **Directory** item.